A bookstore chain's developer is drawing a decision chart for whoever is on duty. The shelf-stocking agents run on Google Kubernetes Engine (GKE) with self-hosted Claude Managed Agents, and a check has shown the older `v1alpha1` API of the Agent Sandbox add-on still in use. Its replacement is `v1beta1`.

The chart branches on the cluster's GKE version:

| GKE version | State | Action |
| --- | --- | --- |
| Before 1.36.3-gke.1767000 | `v1alpha1` is served | Hold upgrades, then move to `v1beta1` |
| From 1.36.3-gke.1767000, before 1.37.2-gke.1325000 | Both are served; unmoved sandboxes can break | Hold upgrades and move immediately |
| 1.37.2-gke.1325000 or later | `v1alpha1` is removed; no sandbox starts without the move | Recover the cluster |

In the last row, don't start with the move. Holding upgrades means configuring a GKE maintenance exclusion and finishing the move before it ends.